A game developer named Tomás told Claude Code to keep at it until his level loader handled every old save format. Halfway through, the team decides to drop the old formats altogether, and he no longer wants Claude chasing that finish line turn after turn.

What he set was a goal, created with the `/goal` command, which makes Claude keep working across turns until a condition is met. An active goal can be removed early with the same command and one keyword:

```
/goal clear
```

Six words do this job: `clear`, `stop`, `off`, `reset`, `none` and `cancel`. Typing `/goal stop` or `/goal cancel` removes the active goal just as `/goal clear` does, so Tomás can use whichever word comes to mind first. Plain `/goal` with no argument only shows the goal and does not remove it.